The current Claude tokenizer was introduced with Claude Opus 4.7. With it, 1M tokens corresponds to roughly 555k words or 2.5M Unicode characters. Models that came before it fit about 750k words into 1M tokens. The same token count therefore holds fewer words on the current tokenizer, which matters when estimating how much text a 1M-token context window can take.